The date up to which a Claude model's knowledge is at its most extensive and dependable is called the reliable knowledge cutoff. For a developer asking how recent the knowledge of Claude Sonnet 5 (`claude-sonnet-5`) is, that date is January 2026. A second figure, the training data cutoff, falls in the same month for Claude Sonnet 5, so January 2026 answers both questions.